**Q: I never set a limit for one of our Claude Enterprise members, but she still has a cap. Where does it come from, and how can I check?**

She inherited it. In a Claude Enterprise organization, each member's usage credit spending is capped by an effective spend limit, resolved from a hierarchy of levels. A member with no per-user override (a limit set for them individually) inherits the limit of their seat tier, their group if your organization uses group-based limits, or the organization-wide default.

To check, call `GET /v1/organizations/spend_limits/effective` in the Claude Enterprise Admin API. It returns every current member with their resolved effective limit, a `source` showing where that limit was resolved from, and their period-to-date spend. The API is in public beta and needs an Enterprise plan with usage credits enabled.